`get_business_snapshot` is the first tool the merchant agent is told to call under the `performance-insights` skill in Anthropic's anthropics/commerce-agents repository. Called for the period the operator asked about, it gives the headline figures, the prior period (`compare_to` and the change percentages), and the alert counts that every later figure is read against. The next step is `query_metrics`, which covers one metric over time and is narrowed to a segment when the question concerns part of the operation.